Before a technical demo, a solutions engineer has two minutes to learn who a new attendee is, how to reach her, and how she rates as a lead. He would like to see actual numbers.

The top of the profile from the contact-research skill in the Common Room plugin (anthropics/knowledge-work-plugins) covers all three. Overview is two sentences on who the person is, their role and their relationship status. Details follows:

```
**Details**
- Title: [title]
- Company: [company]
- Email: [email]
- LinkedIn: [URL]
- Other profiles: [Twitter/X, GitHub, CRM link if available]
```

Scores comes third and appears only if Common Room returned scores. It shows all of them as raw values or percentiles. The skill tells Claude to report `leadScores` as the raw score or percentile, never a label, so the engineer sees the figures themselves.